`stop_reason == "max_tokens"` on a Claude API response that contains `tool_use` blocks signals truncated tool input. Under eager input streaming (`eager_input_streaming: True` on the tool), the Anthropic Python SDK parses that truncated input as a valid partial object. The tool must not run on it, and the request should be retried with a higher `max_tokens`.

```python
tool_uses = [b for b in response.content if b.type == "tool_use"]
if tool_uses and response.stop_reason == "max_tokens":
    raise RuntimeError("tool input truncated; retry with a higher max_tokens")
```